**Q: `session.error` on an `ant` event stream: fatal or not?**

Don't treat it as fatal. A Claude Managed Agents session (beta) may retry after emitting `session.error`, so a loop reading `ant beta:sessions:events stream` should print the error and go on reading. Exiting at that point means missing whatever the session does next.

The text lives at `error.message`. If the stream's `--transform` expression includes `err:error.message`, each line exposes it as `err`, and the loop's `case` statement on the event type looks like this:

```sh
case $(jq -r .type <<<"$event") in
  session.status_idle|session.status_terminated) break ;;
  session.error) printf '\n[Error: %s]\n' "$(jq -r '.err // "unknown"' <<<"$event")" ;;
esac
```

Here `$event` is one JSON line from the stream. Only the two status events break the loop; the error branch has no `break`.